Before sending production traffic to Claude over Amazon Bedrock's `InvokeModel` or `Converse` API, both served by the `bedrock-runtime` endpoint, it helps to find out what the calls will cost. AWS has a web page for Bedrock pricing that a developer can check. Visiting https://aws.amazon.com/bedrock/pricing/ opens it, and it is called the Amazon Bedrock pricing page.